A purchasing clerk has kept his supplier tracker in a local notes file and asks where the plugin will look for it now. Claude for Manufacturing, an unmaintained reference plugin in anthropics/claude-plugins-official, searches for its three open-work blocks (`## Dashboards`, `## Open inquiries`, `## Sourcing events`) in a fixed order. First comes the Open work page, brought in by `install --kind work` with the blocks at `work_path`. Second is an older block in `CLAUDE.local.md` (Claude Code) or the project's memory (Cowork). Third is a table the person pastes, and a send history is never reconstructed. Last, the skill asks. The clerk's older block is read, then moved on the skill's next write:

```
migrate --from <that file> --company <company>
```

The skill publishes, checks `saved` and reports the move. It never deletes the old copy or writes to it again; he can delete it himself.